Non-default values for three request parameters could leave generated text unmarked on one model. The parameters were `top_p`, `top_k`, and `temperature`, and the model was Claude Sonnet 4.6. Apart from that case, text from Claude Sonnet 4.6 was marked, as was text from Claude Opus 4.7 and Claude Mythos 5, on the platforms that "How Claude marks AI-generated content" lists. The mark in question, as reported on November 3, 2026, was Anthropic's text watermark.